**Reference card: where prefix checks on Claude thinking blocks are available**

**What it is.** A prefix check verifies that the content ahead of a returned thinking block (`system`, `tools` and earlier messages) is what it was when Claude produced the block.

**Status.** Stable.

**Trigger.** Every request that sends thinking blocks back to a model with preserved thinking. An application that never calls such a model needs no changes.

**Supported models**

| Family | Model IDs |
| --- | --- |
| Fable | `claude-fable-5-2`, `claude-fable-5-1` |
| Mythos | `claude-mythos-5-2`, `claude-mythos-5-1` |
| Opus | `claude-opus-5-6`, `claude-opus-5-5` |
| Sonnet | `claude-sonnet-5-6`, `claude-sonnet-5-5` |
| Haiku | `claude-haiku-5-5` |

**Platforms marked stable**

- Claude API
- Amazon Bedrock
- Amazon Bedrock (bedrock-runtime)
- Claude Platform on AWS
- Claude Models on Google Cloud (Anthropic managed)
- Claude Models on Google Cloud (Google managed)
- Microsoft Foundry

**Result of a failed check.** The outcome is not uniform. A failure may or may not come back as a 400 error, and the model decides which. When no behavior has been chosen with `prefix_mismatch_behavior`, Claude Fable 5.2, Claude Mythos 5.2, Claude Mythos 5.1, Claude Opus 5.6 and Claude Sonnet 5.6 are listed as returning a 400 error. Claude Fable 5.1, Claude Opus 5.5, Claude Sonnet 5.5 and Claude Haiku 5.5 are listed as "Possible 400 error." The Message Batches API is an exception: batch items that leave `prefix_mismatch_behavior` unset get no error, and the API can drop the failing blocks.

**Coding stance.** Write for both outcomes, the rejected request and the request that fails the check without an error.